**Q: I'm brand new to Claude Cowork and do marketing ops. Will Anthropic's marketing ops webinar help me with setup, and does it say what to do with a report once it's finished?**

It covers both. Anthropic's on-demand webinar "Claude for Marketing Ops and Analytics" teaches how to get started by setting up Claude Cowork with the connectors and skills that marketing ops workflows need. For finished reports, it shows how to turn them into shareable dashboards and into follow-up tasks that a team can act on. The webinar also teaches two workflows, a weekly metrics report and a fully automated campaign intake process, presented by Ian Chan and Annabel Custer of Anthropic's marketing team.